`folder-sharing` is the skill in the Claude Marketplace's Folder plugin that covers sharing a file or a folder from Folder with a link. The options named in its description are anyone with the link, a password, anyone, and an end date. The skill also covers stopping a link and explains where company sharing and invites are set.